**I connected to the Claude Managed Agents event stream thinking that "stream" meant word-by-word output. Instead I get whole messages. Did I pick the wrong endpoint?**

The endpoint is right, and whole messages are its default. A session event stream buffers each `agent.message` and emits it only once the model request that produced it has completed.

To show the response while the model is still writing, use event deltas, a beta feature that you request with the `event_deltas[]` query parameter. In the Python SDK:

```python
with client.beta.sessions.events.stream(
    session.id, event_deltas=["agent.message"]
) as stream:
    for event in stream:
        print(event.type)
```

Treat the incremental text as a best-effort display aid. The buffered `agent.message` still arrives afterward and remains the authoritative record, so render its content in place of the preview once you have it.